**Seeing when Anthropic staff access workspace data**

*Someone mentioned there's a log of Anthropic people looking at our data. What is it called, and will I get it for all our workspaces once we offer EFS?*

It's called Access Transparency. It's a Compliance API record of access to your data by Anthropic personnel, and it extends only to what Access Transparency covers.

You won't automatically get it everywhere. In the organization that carries your Enterprise Frontier Safeguards (EFS) customers' traffic, it turns on one workspace at a time, for example when you turn on EFS for that workspace. The other workspaces get no records unless Access Transparency is already on for your whole organization. Turning it on is permanent, and recording can start up to 2 hours later.